**The `SharedArrayBuffer` check for Zoom HD features**

`SharedArrayBuffer` is the browser capability to test for when deciding whether HD features are available in a Zoom Meeting SDK for Web app. The browser-support reference in the Zoom plugin for Claude (`anthropics/knowledge-work-plugins`) tests whether its type is `'function'` and stores the result in `hasHD`. The reference also notes that features requiring SharedArrayBuffer, such as sending 720p video, need COOP/COEP headers to be enabled.

```javascript
// Check SharedArrayBuffer for HD features
const hasHD = typeof SharedArrayBuffer === 'function';
```